The path `/v1/messages/batches` is the one endpoint named as applicable under the data handling terms for batch processing on Claude Platform. It belongs to the Message Batches API, which takes many Messages requests together for asynchronous processing. Three terms apply to it: the endpoint is not eligible for zero data retention (ZDR), it is not eligible for HIPAA, and the request and response data of a batch is stored for up to 29 days after the batch is created.